Going from raw RNA counts and ATAC peak data to a trained MultiVI model in one call takes two AnnData inputs and yields two outputs: a MuData object with the joint representation, and the model itself. By default the run uses no batch key, 4,000 highly variable genes, 50,000 top peaks, 20 latent dimensions and at most 300 training epochs. The function that does this is `analyze_multiome`, supplied in the MultiVI reference of the bio-research plugin's scvi-tools skill (repository anthropics/knowledge-work-plugins).

```python
mdata, model = analyze_multiome(
    adata_rna,
    adata_atac,
    batch_key="sample"
)
```